**Can a service account update a customer's key and bucket?**

Yes, provided it has the admin role in the platform's Anthropic organization; a user with that role qualifies too. The access token of either one authorizes changes to the key and bucket settings of an end customer who holds their own storage under Enterprise Frontier Safeguards (EFS, beta) on Google Cloud. A 404 response is a question for the Anthropic account team. These updates go through the beta data controls API.